**Q: My plan is to add the Gmail connector to Claude Tag now and switch it on for one channel later. It stays off until I enable it somewhere, right?**

It doesn't. In Claude Tag, the first credential that you add for a service from the **Claude's connectors** tab is on in every workspace and channel the moment it's saved.

If you want a Google connector to reach fewer places, look into where a new connector applies before the credential is saved. On the Google sign-in route, do that before you sign in with Google, because approving the consent screen saves the credential. On the service-account route (the **Custom connector** entry), do it before you click **Connect** to save the connector.